Primed reasoning, Netomi's technique of working through much of a brand's complexity in advance, was illustrated by Netomi CEO Puneet Mehta with one of the brands the company works with. That brand has about 4,000 products. Mehta said the reasoning happens once, and then happens again when a new product comes in. The conclusions are kept in Netomi's digital world model, a structured graph of the brand.